A print shop's developer already has a small wrapper around `xdotool` and wants `claude-opus-5-6` to operate the job-queue software with it. In the Claude Python SDK, the beta `BetaAbstractComputerToolset20260801` class from `anthropic.tools.computer` turns that wrapper into a driver for the computer use tool. Each method takes a `BetaToolsetCallContext` and an input type from `anthropic.types.beta`.

```python
class QueueDesktop(BetaAbstractComputerToolset20260801):
    def __init__(self, display, **options):
        super().__init__(**options)
        self.display = display

    def screenshot(self, context: BetaToolsetCallContext, input: BetaComputerScreenshotInput) -> BetaScreenshotResult:
        return BetaScreenshotResult(data=self.display.png_base64(), media_type="image/png")

    def cursor_position(self, context: BetaToolsetCallContext, input: BetaComputerCursorPositionInput) -> BetaComputerCursorPositionResult:
        x, y = self.display.cursor()
        return BetaComputerCursorPositionResult(x=x, y=y)

    def type(self, context: BetaToolsetCallContext, input: BetaComputerTypeInput) -> None:
        self.display.type(input.text)

    def key(self, context: BetaToolsetCallContext, input: BetaComputerKeyInput) -> None:
        self.display.press(input.text, input.repeat or 1)

    def close(self) -> None:
        super().close()
        self.display.close()
```

The screenshot `data` is a base64 PNG. Calling `super().close()` first means that no call is still using the desktop when it closes. Because `type` and `key` are implemented, the constructor needs a `confirm` callable unless `configs` turns them off.